**Three mistakes when reading Message Batch results, with corrections**

These fixes apply to Claude's Message Batches API as used from the Anthropic Python SDK. In the snippets, `batch` comes from `client.messages.batches.retrieve(...)` and `result` is one item yielded by `client.messages.batches.results(...)`.

**Mistake 1: equating `"ended"` with success.** A batch can reach `processing_status == "ended"` with failed requests inside it. Print the totals, then examine each result's own type.

```python
print(f"Succeeded: {batch.request_counts.succeeded}")
print(f"Errored: {batch.request_counts.errored}")
```

**Mistake 2: assuming the message content is a ready-made string.** A succeeded result holds a message made of content blocks. Select the text block by its type, and supply a default for messages that have none.

```python
msg = result.result.message
text = next((b.text for b in msg.content if b.type == "text"), "")
```

With no text block present, `text` becomes an empty string.

**Mistake 3: sending every failure again unchanged.** The right response depends on what went wrong, and the error object to inspect is two levels down, at `result.result.error.error`.

```python
if result.result.type == "errored":
    api_error = result.result.error.error
    if api_error.type == "invalid_request_error":
        needs_fixing.append(result.custom_id)
    else:
        retry.append(result.custom_id)
elif result.result.type == "expired":
    retry.append(result.custom_id)
```

Here `needs_fixing` and `retry` are ordinary lists that collect the caller's request labels. An `"invalid_request_error"` is a validation failure, so that request must be repaired first. Other errors originate on the server and are safe to retry, and an expired request is resubmitted.